**Does the SDK come with a desktop?**

A TypeScript developer at a print shop wants Claude to operate the shop's layout software on a virtual machine. Before writing the code that connects Claude's computer use tool (screenshot, mouse and keyboard control of a desktop) to that machine, the developer checks whether something ready-made exists, and whether it includes the machine too.

The browser and computer use SDK toolsets provide the connecting part. They are classes in the Anthropic Python and TypeScript SDKs that connect the browser use tool or the computer use tool to a browser or desktop. Since the project is in TypeScript, it can use them.

They do not provide the environment. The browser or desktop is one that you supply, so the print shop still sets up its virtual machine with the layout software and connects it through the toolset class.